**Errors that show Claude Code's sandbox is blocking outside writes**

`Operation not permitted` on macOS, or `Read-only file system` on Linux and WSL2, is the expected result when an administrator checks that a Claude Code Bash sandboxing policy stops Claude's shell commands from writing outside the project. The check writes to the home folder, so it has to start from a project folder that is not the home folder. From there, launch Claude Code in manual permission mode:

```bash
claude --permission-mode manual
```

Then have Claude run the following command and give your approval when asked:

```bash
touch ~/sandbox-probe
```